An engineer at a ticketing agency has found the calls she needs for a webinar series and now has two questions: which permissions her app must request, and whether she can copy paths from a sample workflow. The Zoom Events API reference in the partner-built Zoom plugin (Anthropic's knowledge-work-plugins repository, file `events.md`) addresses both. On permissions, it notes that scope names are defined per operation and are frequently granular. She should therefore check the Zoom API Hub page for each operation to get the exact scopes before implementation.

On paths, the reference divides the work. The `events.md` file is meant for endpoint discovery and inventory. The plugin's `../examples/` folder is for orchestration patterns and should not be treated as canonical for path names. She takes her paths from `events.md` and her workflow patterns from the examples.